**True or false: six statements about data residency on Claude Platform**

**1. One setting governs both where Claude runs and where data is stored.**
False. Data residency, a stable feature, has two independent controls. Inference geo chooses where the model runs for each request. Workspace geo chooses where data rests and where endpoint processing, such as image transcoding and code execution, takes place.

**2. A model that predates Claude 4.6 quietly ignores `inference_geo`.**
False. The API answers such a request with a 400 error. Support begins with Claude 4.6.

**3. `inference_geo` can be sent on Claude Platform on AWS.**
True. It is available there, on the first-party Claude API, and on Claude Models on Google Cloud (Anthropic managed). The OpenAI SDK compatibility endpoint does not provide it.

**4. Amazon Bedrock users pick a region with `inference_geo`.**
False. On Bedrock, and on Claude Models on Google Cloud (Google managed), the endpoint URL or inference profile determines the inference region. The parameter is also not applicable on Claude in Microsoft Foundry, where deployments hosted on Azure can keep inference in the United States through the US Data Zone Standard deployment type.

**5. A self-hosted sandbox in Claude Managed Agents moves memory store contents off Anthropic's storage.**
False. Self-hosting keeps tool execution and the sandbox filesystem on infrastructure that the customer controls. Anthropic continues to store the contents of attached memory stores and copies them to the sandbox for the session.

**6. Data residency is eligible for zero data retention (ZDR).**
True, with an exception: restrictions apply to Covered Models.